The reviewer note is a required part of every dashboard under the Claude for Legal dashboard template in Anthropic's claude-for-legal repository. It keeps the same one-block format used for any other output and covers sources, scope, flags and before-relying. It appears third, after the summary stats and before the charts. The template's reason for requiring it is brief: "Dashboards don't skip the safety metadata."